Fatima, a QA engineer, asks Claude to smoke-test her company's staging site from a Claude Code cloud session. The `curl` check prints:

```text
CONNECT tunnel failed, response 403
```

The browser test in Chrome fails too, with `net::ERR_TUNNEL_CONNECTION_FAILED`. The site loads normally from her desk, so she nearly files a bug against the test suite.

Her session is Anthropic-hosted, which means its outbound traffic passes through the security proxy, an HTTP/HTTPS network proxy. For either of these errors, the thing to check is whether the cloud environment's network access allows the host. If the environment uses **Limited** access, sessions reach package registries and other allowlisted domains, and the **Allowed domains** field is where she can add the staging host.